**`pretty` is the `--format` value that is not JSON**

`pretty`, one of the output formats of the Claude API's `ant` CLI, draws a box around the response so that people can read it. What it prints is not JSON. The `auto` and `json` formats are the ones that print indented JSON. In full, `--format` accepts `auto`, `json`, `jsonl`, `yaml`, `pretty`, `raw` and `explore`.

```bash
ant models retrieve --model-id claude-opus-5-6 --format pretty
```